The sandbox chart, `kubernetes/chart`, is deployed once per environment at the end of a Kubernetes rollback of self-hosted Claude Managed Agents, after Helm has succeeded with the old server chart. Run it from the old release's archive:

```bash
helm upgrade cma kubernetes/chart --namespace cma -f cma-values.yaml --wait
```

For each environment, replace the Helm release name, the namespace and the sandbox values file with that environment's own.